Error analysis and LLM judge calibration are two topics for which a Claude Code user working with Langfuse has references available. Langfuse is the open-source LLM engineering platform whose scope includes evaluation as well as tracing and prompt management. The references on both topics ship as part of the Langfuse plugin, which is listed in the Claude plugin marketplace on claude.com.